Three consecutive months without participation move a WG Member of a Model Context Protocol (MCP) group from active to emeritus status, and showing renewed participation is the way back. Anyone holding this group-level tier is also expected to keep up good-faith contributions and to keep three details in the group's member list: name, organization and Discord name. The emeritus rule and these WG Member responsibilities are part of SEP-2149, the Final process proposal on group governance created 2025-01-15.